**Handover memo: what to settle before setting up Enterprise Frontier Safeguards for customers**

You are taking over the work of offering Enterprise Frontier Safeguards (EFS), a beta arrangement that places a customer's Claude safety data in a bucket held by us or by the customer. Four items come in order.

First, get approval. Anthropic has to approve a company before it offers EFS to customers. Ask through the Anthropic account team, or through the Anthropic sales team if there is no account team. A company not yet approved to use EFS itself applies for EFS before anything else.

Second, check the rules on protected health information (PHI). On Claude Platform, accepting the terms opens EFS only to organizations that don't process PHI, and a Business Associate Agreement (BAA) with Anthropic makes no difference to that. With a BAA, EFS is not currently available on Amazon Bedrock or Claude Models on Google Cloud (Google managed). A company with both a BAA and Legacy Zero Data Retention (ZDR) uses EFS in a new organization. It must not confirm that its current organization is free of PHI, whether in the Verification Portal or through its account team.

Third, pick the platform. The beta covers the Claude API, Amazon Bedrock (bedrock-runtime), Claude Platform on AWS, Claude Models on Google Cloud (Anthropic managed) and Claude Models on Google Cloud (Google managed). Amazon Bedrock has a separate process for applying and setting up. Claude Models on Google Cloud (Google managed) has its own setup steps, used in place of the standard ones.

Fourth, set up the organization. The standard setup is done once: accept the terms, connect the bucket and create the workspaces.